# Code review: a packaging job that preinstalls Claude Desktop's SSH programs

The job under review prepares Linux hosts for Claude Desktop SSH remote sessions with `sshHostProgramsPreinstalled` set to `true`, which makes the app run its remote server and Claude Code from `/usr/libexec/claude-desktop-ssh`.

**Version inputs.** The job uses one version variable for both programs, but there are two versions. Both are in the Claude Desktop release notes, under the release that the devices will run. Set `CODE` from `Bundled Claude Code version` and `HELPER` from `SSH helper version`, the version of the remote server.

**Claude Code download.** The job fetches only the binary. Fetch the manifest and its signature too, with `CODE_BUILD` set to the host's build, such as `linux-x64`:

```bash
curl -fsSLO "https://downloads.claude.ai/claude-code-releases/$CODE/manifest.json"
curl -fsSLO "https://downloads.claude.ai/claude-code-releases/$CODE/manifest.json.sig"
curl -fsSL -o claude "https://downloads.claude.ai/claude-code-releases/$CODE/$CODE_BUILD/claude"
```

**Strip step.** The pipeline strips every program that it packages. Disable that for these two files, along with any other step that rewrites programs, because both have to remain exactly as downloaded.

**Install step.** Stage `server` and `claude` in a folder that only root can write. As root in that folder, with `HELPER` and `CODE` set, run:

```bash
P=/usr/libexec/claude-desktop-ssh
install -d -m 0755 -o root -g root "$P" "$P/srv" "$P/srv/${HELPER:?}" "$P/ccd-cli"
install -m 0755 -o root -g root server "$P/srv/${HELPER:?}/server"
install -m 0755 -o root -g root claude "$P/ccd-cli/${CODE:?}"
```

On hosts with an application allowlist, the job also has to add both installed files to the list.

**Repair step.** The job runs `chown` and `chmod` on an installed file whose owner or mode is wrong. That leaves a gap: an account that opened the file for writing while it was misconfigured can still alter its contents afterward. For a wrong owner, mode or checksum, have root delete the file and install it again.